**Our infra team wants the EFS CloudFormation file in our repo for rollout. Is the publicly documented copy the same as what the Console hands out?**

No, so don't roll out that copy. The CloudFormation template shown in Anthropic's documentation for an Enterprise Frontier Safeguards (EFS) customer-held Amazon S3 bucket is a reading copy, published so that you can review each role's full policy. Its trust policies hold a placeholder where Anthropic's AWS organization ID belongs:

```yaml
aws:PrincipalOrgID: o-xxxxxxxxxx
```

Each call from Anthropic is checked against that condition, and `o-xxxxxxxxxx` is only a stand-in. Use the published version to study the seven roles and the bucket policy. For the actual deployment, use the file that the Claude Console gives, and deploy it as it is.